**Paths that Claude Desktop refuses for a status line**

A file under `/home`, `/net`, or `/Volumes` on macOS or Linux won't be run by Claude Desktop on third-party (3P) to produce the organization text above the message box. Neither will a file that root doesn't own, one with a parent folder that root doesn't own, or one where group or others have write access. On Windows, anything outside `Program Files` and `Program Files (x86)` on the Windows installation drive is ruled out. These location rules keep the status line program where users can't change it.